**Up-front refusals by Claude Code's `SendMessage`**

`SendMessage`, which Claude Code sessions use to message each other, gained two up-front refusals in August 2026. Version 2.1.235 (August 18, 2026) made it refuse messages too large for cross-session delivery instead of silently dropping them. Version 2.1.236 (August 19, 2026) made it refuse further messages to a session once a rapid burst would exceed what that session's inbox accepts, instead of reporting them as sent while they were dropped.